**Print statements around the tool loop**

A bike-share operations agent uses the Anthropic SDK's tool runner, the component that runs the app's tools. To see what happened in a run, the developer reads interleaved print statements: "sending request," "running tool," "done." The rest of the service already reports to an OpenTelemetry setup.

SDK tracing brings the Claude calls into that picture. OpenTelemetry describes work as spans, records of individual operations. With SDK tracing, the Anthropic SDK emits OpenTelemetry spans in your application: for each request that it sends, and for each tool that its tool runner runs.

This is the application-side part of Claude Platform's OpenTelemetry support, since the spans originate in the developer's own process. The other part, API tracing, consists of spans sent by the Claude API. For replacing the print statements, SDK tracing is the match.